**Credentials vanish after the registry redirects**

A platform engineer named Mei moved her team's plugin zip files to a separate storage host and had the old registry address redirect there. Installs in Claude Code now reach the storage host with no credentials attached.

This is how Claude Code treats `archive` plugin downloads. An origin is the combination of scheme, host, and port. When a download is redirected off the archive URL's origin, the redirected request carries none of the configured authentication: no values from a `headers` field, and no output from a `headersHelper` command (the command whose JSON output becomes HTTP headers). That holds whether they were set on the marketplace's `url` source or on the plugin's own entry.

If the storage host needs those headers, Mei can avoid the redirect by putting the file's final address in the entry's `source.url` and setting the headers on that plugin entry.